**What are "acceleration limits" on the Claude API, and which error code do they trigger?**

Acceleration limits are API limits that come into play when your usage rises sharply. In a release note dated August 11, 2025, Anthropic warned that some customers might encounter 429 errors, of type `rate_limit_error`, following a sharp increase in API usage because of these limits. The code was a change: similar scenarios had previously produced a 529 `overloaded_error`. If your alerts or retry logic were written before August 2025 and expect a 529 after a sudden traffic spike, make sure they also handle a 429 in that case.